A wedding photographer keeps losing track of leads, and the system where he stores his contacts turns out not to link directly to Claude. He wonders whether he is stuck.

Branch B of the example transcripts for smb-onboard, the onboarding skill in Anthropic's Small Business plugin, covers an owner whose tool has no Cowork connector. There, a made-up design studio owner named Dev uses Pipedrive as the CRM, the tool that holds customer leads. Claude says, "we don't have a Pipedrive connector yet", and offers two routes:

- **Zapier connection:** about ten minutes of setup, after which lead scoring and drafted follow-ups work from inside Pipedrive.
- **CSV export:** the owner exports leads as a CSV whenever a call list is wanted, and Claude works from that file.

Claude ends by asking, "Which do you prefer?" and the owner chooses.